An online store generates product descriptions overnight in Java, counting tokens first and then submitting batches. Its messages are lists of content blocks, and after upgrading to v3 of the Claude API's Java SDK the builder methods that took those lists have disappeared.

They were renamed on the builders of `MessageCreateParams`, `StructuredMessageCreateParams`, `MessageCountTokensParams` and `BatchCreateParams.Request.Params`. The beta and non-beta names from v2 map to one v3 name per role:

| v3 name | Replaces in v2 | Replaces in v2 beta |
| --- | --- | --- |
| `addUserMessageOfContentBlockParams` | `addUserMessageOfBlockParams` | `addUserMessageOfBetaContentBlockParams` |
| `addAssistantMessageOfContentBlockParams` | `addAssistantMessageOfBlockParams` | `addAssistantMessageOfBetaContentBlockParams` |
| `addSystemMessageOfBlocks` | `addSystemMessageOfBlockParams` | `addSystemMessageOfBetaContentBlockParams` |

The system method breaks the pattern of the other two, so a blanket search-and-replace would get it wrong. The store needs to update both its token-counting code and its batch code.